**`confirm` gating: the one safety step the SDK applies**

`confirm` gating is one of five safety steps for the beta computer toolset in the Claude Python and TypeScript SDKs, and the only one the SDK applies, through the approval callable you pass.

| Step | Applied by |
| --- | --- |
| Isolate the desktop | You |
| Gate real-effect actions with `confirm` | The SDK, using your callable |
| Keep terminals and launchers off the desktop | You |
| Refuse bad input | You |
| Treat the screen as untrusted | You |

"You" means your driver and your deployment. The security considerations for the computer use tool hold too.